The `--worktree` flag in Claude Code starts a session in a new git worktree. Changes made during that session stay isolated from your main checkout. By default the worktree contains a checkout of the entire repository. In a large repository, the `worktree.sparsePaths` setting narrows that to listed directories plus root-level files, which makes worktrees quicker to start and smaller on disk.